**Q: My understanding is that the Claude Compliance API only returns activity logs, not the chats themselves. Correct?**

No, it covers more than that. Anthropic describes the Claude Compliance API as giving Primary Owners programmatic access to four kinds of their organization's usage data: activity events, chats, files and projects. Chats are on that list alongside the activity events you had in mind. The Primary Owner role matters twice here, since Primary Owners are both the ones given this access and the ones who turn the Compliance API on. Anthropic's on-demand webinar "Securing & Governing Claude: The Compliance API and Security Integrations" covers what the API exposes and how Primary Owners enable it.